Two partners at the same firm draft patents very differently, and each refuses to use software that would flatten their work into a generic voice. The practice group leader needs a tool both will accept.

Solve Intelligence, which runs on Claude, treated this as the harder problem. Angel Wang, its Partnerships Lead, explained in Anthropic's case study: "Two excellent attorneys can look at the same invention and make very different choices about claim scope, drafting style, level of detail, or how aggressively to distinguish the prior art." The company built that judgment into the product through templates, prompt libraries, project instructions and custom skills. Claude follows them at every step, so drafts match each attorney's and firm's style and come back already reading like that attorney's work.